Some products built on Claude give outside users no way to prompt or direct the model. A company with such a product classifies each of its offerings and takes three questions to its Anthropic account team: how many user profiles are required, how traffic should be separated, and how the zero data retention eligibility check applies. The company can go without the Platform Zero Data Retention terms for those offerings once the account team has confirmed that it has only non-promptable offerings.